**Exercises: preparing data for a Claude API cost audit**

**1.** An engineer deriving rates from the Usage and Cost Analytics API sends these groupings. What is missing?

```
GET /v1/organizations/analytics/cost   group_by[]=model  group_by[]=service_tier
GET /v1/organizations/analytics/usage  group_by[]=model  group_by[]=service_tier
```

*Answer.* Grouping both reads by `model` and `service_tier` is correct, but the cost read also needs `group_by[]=token_type`. Each `token_type` value names the matching `/usage` field, so a cost row whose value is `output_tokens` is divided by the `output_tokens` count.

**2.** Suppose prices for the organization's traffic differ by `inference_geo`. The engineer adds that grouping to `/cost` alone. Is that enough?

*Answer.* No. `inference_geo`, like `context_window` and `speed`, goes on both `/cost` and `/usage` wherever prices differ by it.

**3.** A developer wants to know how large a long `system` prompt is before deciding whether to trim it. Must the prompt be sent for a model response?

*Answer.* No. `count_tokens` returns the token count of a prompt or file with no inference run.

**4.** The developer decides to trim that `system` prompt and remove two entries from `tools`. What has to be read before the diff is proposed?

*Answer.* The Preserved thinking page. It says which models run the preserved thinking check and what a failed check does on each one. The same reading is required before a cost-saving edit to conversation history or a switch to another model.